**Linux admin here. Our `/home` is an autofs map. Has Claude Code done anything about start-up on that kind of setup?**

It has. Claude Code 2.1.323 improved start-up on Linux when `/home` is an autofs map: Claude Code no longer looks up files in `/home` itself.

There is also a variable for other layouts. If your map root is deeper than one folder below `/`, set `CLAUDE_CODE_AUTOMOUNT_ROOTS`. A root at `/home` is exactly one folder below `/`, so it is the case that the improvement covers directly, while the variable is meant for map roots nested further down the tree.